IDs from a self-hosted Claude Managed Agents server look like `sesn_local_01…` by default, while the hosted Claude Managed Agents service gives IDs like `sesn_01…`. The extra `local` after the prefix comes from the default value of `server.id_marker`. An operator who wants self-hosted IDs in the hosted format sets that key to `none` in the YAML settings file, or sets the variable `CMA_SERVER__ID_MARKER` to `none`.